**Q: Which tools does the Intuit Accountant Suite connector list for accounts and attachments?**

The Intuit Accountant Suite connector, which lets accounting and bookkeeping firms work on QuickBooks client books from Claude, lists five tools in each group. The five account tools share the `accounts_` prefix, and the five attachment tools share the `attachments_` prefix:

```
accounts_balances
accounts_create
accounts_get
accounts_search
accounts_update

attachments_begin_upload
attachments_upload
attachments_link
attachments_search
attachments_delete
```

Both groups include a search tool, `accounts_search` and `attachments_search`. Two of the attachment tools have upload in their names, `attachments_begin_upload` and `attachments_upload`. These names come from the Tools list on the connector's Claude marketplace page.